**Q: I'm building a multi-turn chat in C# on Claude's beta Messages endpoint with compaction on. What's the right way to add the assistant's reply to my history without losing anything?**

Wrap the JSON of every response block and append the result as an assistant message. With `resp` as the `BetaMessage` you received and `messages` as your history list:

```csharp
using System.Linq;
using Anthropic.Models.Beta.Messages;

messages.Add(new BetaAssistantMessageParam { Content = resp.Content.Select(b => new BetaContentBlockParam(b.Json)).ToList() });
```

This approach keeps thinking and compaction blocks intact when the conversation is sent again. The wrapping is necessary because, in the Anthropic C# SDK, the response type `BetaContentBlock` cannot be assigned to the request type `BetaContentBlockParam`, and no `.ToParam()` method exists.